**`Couldn't save your login` in Claude Code**

This error means you signed in with claude.ai, but Claude Code couldn't write the login to its credential store, so the login didn't complete. On macOS, one cause is the login keychain locking, for example on sleep or idle, after Claude Code has already read or saved credentials in it during the same session. Two of its wordings are:

```text
Couldn't save your login. If your Mac's keychain is locked, unlock it and log in again.
Couldn't save your login. Try logging in again.
```